Every time Farid calls his custom code-review agent in Claude Code, he pastes in the same notes about his repository's quirks, because the agent starts without what it worked out last week. He keeps those notes in a text file on his desktop.

Claude Code 2.1.33 (February 6, 2026) added support for a `memory` frontmatter field for agents. Frontmatter is the block of settings at the top of an agent's definition, and this field enables persistent memory for the agent. It takes one of three scopes: `user`, `project` or `local`. Since Farid's notes concern one repository, he chooses `project`:

```yaml
---
memory: project
---
```

The other two values are written the same way, as `memory: user` or `memory: local`. The field was introduced in 2.1.33.